**Q: Our team reissues GitHub tokens every so often. Must I recreate each Claude Managed Agents session to get the fresh token onto its mounted repo, or is there a lighter way in Java?**

There's a lighter way: rotate the token on the existing session by updating the repository's resource. In the Anthropic Java SDK's beta API, the call takes the resource ID plus a `ResourceUpdateParams` carrying the session ID and the replacement token:

```java
import com.anthropic.models.beta.sessions.resources.ResourceUpdateParams;

client.beta().sessions().resources().update(repoResourceId, ResourceUpdateParams.builder()
    .sessionId(session.id())
    .authorizationToken("ghp_your_new_github_token")
    .build());
```

`repoResourceId` is the mounted repository's own ID. Obtain it from `client.beta().sessions().resources().list(session.id())`; if the repository is listed first, `.data().get(0).asGitHubRepository().id()` on that result yields it.